**New to Claude Code. What are the exact steps for tap-to-record voice input, and how do I know it's actually recording?**

Voice dictation in the Claude Code CLI needs a Claude.ai sign-in and a local microphone. With those in place, tap mode takes three steps:

1. Turn it on by running this command:

```
/voice tap
```

2. Make sure the prompt input is empty, then tap `Space`. That begins the recording.
3. Speak your prompt, then tap `Space` once more to stop.

The footer is your indicator. While the microphone is recording, it reads `● REC · tap to send`. The empty input in step 2 matters, because the first tap starts a new recording only when nothing is in the prompt yet.